To keep an agent running when Claude Sonnet 5.5 misnames a tool or parameter slightly, the application can either forgive the slip or ask for a correction. Forgiving works when only one match is plausible: a call to `bash` can run the declared `Bash` tool despite the case difference. Asking for a correction means spelling out the exact name expected, which usually gets a corrected call one turn later. That message goes back in a `tool_result` marked `is_error: true`.